Preserved thinking rules out application code that rewrites earlier tool results. On models that have it, including Claude Haiku 5.5, Claude Sonnet 5.5, Claude Opus 5.5 and Claude Fable 5.2, editing an earlier turn invalidates the thinking blocks that already follow it, and the Claude API request can then get a 400 error. An example to avoid is the prune Anthropic tested, which at each task boundary replaced every search result of over 2,000 characters with a one-line extract.